An agronomist joining a crop-advice app built on Claude pulls the project and looks for the scored results page her colleague described. Neither the page nor any tool to produce it is in the checkout.

That is expected for an eval committed through `/claude-api build-eval`: `report.html` is listed in `.gitignore`, and the lite report builder, `shared/evals/report/build-report-lite.mjs`, ships with the claude-api skill rather than in the repo. She runs any `/claude-api` command, which extracts the lite builder along with the guides, and then runs the builder with `node` on the flow's directory:

```bash
R="<base directory>/shared/evals/report"   # the "Base directory for this skill" shown when the skill loaded
B="$R/build-report.mjs"; [ -f "$B" ] || B="$R/build-report-lite.mjs"
node "$B" .claude/hillclimb/<flow>/
```

The command uses the full `build-report.mjs` if it is on disk and otherwise falls back to the lite builder.